An energy-billing startup's support classifier mislabels certain customer complaints. One developer reproduces the bug by trying prompts in Anthropic's web dashboard, while an analyst sorts the same complaints with Claude inside a spreadsheet. Both believe the agreement that covers their production API calls follows them into those tools.

Neither tool is covered. Legacy zero data retention (Legacy ZDR) means Anthropic does not store prompts or responses at rest after an API response, except to comply with law or combat misuse. Any usage in the Claude Console, including playground, falls outside it, and Claude for Excel is not currently ZDR-eligible. To keep the debugging under the arrangement, the developer can send test requests from code to the Claude Messages API in the ZDR-enabled organization, using only features that the feature eligibility table lists as eligible.